To find out which decisions a Model Context Protocol (MCP) working group takes at each level, read the group's charter, where they are set down in the Authority and Decision Rights table. Approval of the charter covers this table too. Altering it later means amending the charter, which needs approval from Core Maintainers and an entry in the charter's Changelog.